**`error.details.error_code` in Create Plugin responses**

`error.details.error_code` is the field in the response body that carries the specific error code when the Plugins API's Create Plugin endpoint, `POST /v1/organizations/plugins`, fails for one of its own reasons. Values include `plugin_name_taken`, `skill_name_taken`, `registration_pending` and `unsupported_charset`. Not every failure has one of these codes, because Create Plugin, like any method, can also return the general HTTP errors. The Plugins API is limited to Claude Enterprise organizations. It is not available to Claude Platform (Claude Console) organizations or to organizations with HIPAA readiness enabled.